Who can issue Compliance API credentials in claude.ai, and how? In an organization that is part of a Claude Enterprise tenant, the primary owner or an organization owner can, once the Compliance API is enabled. They sign in, open **Organization settings**, choose **API** (`claude.ai/admin-settings/api-access`), and find the **Keys** section. From there the sequence is **Create key**, a name, at least one scope, and **Create**. The result is a Compliance Access Key that covers that one organization.